**What's a practical use for stop sequences on the Claude API besides marking the end of a format?**

They work as content-aware early exits. A stop sequence is a string that ends generation as soon as the model produces it. Choose a sentinel for the case where the model cannot proceed, for example `<CANNOT_REVIEW>`, register it as a stop sequence on the request, and tell the model in the prompt when to emit it:

```
If the input cannot be reviewed, output <CANNOT_REVIEW>.
```

When an unusable input arrives, generation ends at the sentinel, and you avoid paying for output tokens that explain the problem. Unlike `max_tokens`, which the model never sees, this exit depends on what the model finds in the input.